**Triage in the Claude Security plugin**

The Claude Security plugin for Claude Code has a triage feature, announced in beta on November 24, 2026. Its input is a SARIF file that holds the findings from a user's existing scanners. The plugin checks each finding and returns the ones it judges valid, in fix order. Anthropic attaches two cautions: users should check the findings the plugin rejects, and they should supply only a list that comes from a source they trust.